**The ipSAE script and its companions**

An interface predicted-aligned-error score from Dunbrack, 2025, known as ipSAE, is one of the measures a binder screen with Claude Code must be able to compute, so a script for it has to be installed. Alongside it go Biopython, DSSP and DockQ. Two slots allow a choice: solvent accessibility can come from freesasa or another such library, and either TM-align or US-align is accepted. Together these make up the analysis software that the Binder Gauntlet guide in `anthropics/life-sciences` requires.